**Question from an experienced integrator:** Going by the name, I assumed Claude Tag's `bearer` credential is strictly for OAuth bearer tokens. Our vendor wants two custom headers. Am I out of luck?

**Answer:** The `bearer` type covers that case. It adds HTTP headers to Claude's request, overwriting any header already there under the same name. List them in `headers`, where every object needs a `name` and a secret `value`:

```json
"auth": {
  "type": "bearer",
  "headers": [
    {"name": "X-Vendor-Key", "value": "YOUR_KEY"},
    {"name": "X-Vendor-Account", "value": "YOUR_ACCOUNT"}
  ]
}
```

Name comparison ignores case, and a credential can't repeat a name, so `X-Vendor-Key` and `x-vendor-key` together would be a duplicate. Some names, such as `Host`, are off limits. The Claude Tag API is a beta for Claude Enterprise organizations.